Adobe CX Enterprise Coworker, a plugin in the Claude marketplace, is meant for marketers and business practitioners. Its listing says these users can work in natural language to do three kinds of things across Adobe CX Enterprise: access insights, analyze customer experiences, and complete marketing tasks.